Agent Skills offer capabilities that prompts alone cannot, and the reason lies in where Claude operates. Its environment is a virtual machine (VM) with filesystem access, so a Skill can take the form of a directory. That directory holds instructions, executable code and reference materials, arranged much like the onboarding guide you would put together for someone joining your team.